The workspace's **View memory files** option is part of the cleanup when protected health information (PHI) is posted in a public Slack channel where Claude Tag, the Claude app for Slack channels, is turned on. Workspace notes saved from that channel survive removal of the channel's scope, so an Owner opens the workspace's page on the **Channels** tab, chooses **View memory files** from its **⋯** menu, and deletes every note that contains the information. A deleted note drops out of what Claude reads in all channels right away.